**Worked example: a memory system with no login page**

David Loker, VP of AI at the code review company CodeRabbit, described a side project in Anthropic's May 27, 2026 article about the company. He was building a memory system and spent hours iterating with a coding agent until everything ran. When he asked the agent how to use it, the instructions told him to pass in a user token, yet no login page existed.

**What went wrong.** Loker had specified that the system required users but had never said those users needed a way to sign in. He placed this kind of failure upstream of the model: experienced developers internalize knowledge, assume without realizing it that the agent shares it, and omit requirements that feel obvious. The agent fills each gap with something it finds plausible, and the guess often departs from the developer's intent.

**Why it cost so much.** More work gets stacked on top before the flaw appears. "In AI workflows, late validation can be very expensive," Loker said. CodeRabbit's working thesis matches this: planning quality determines output quality, and cheaper code generation raises the price of heading the wrong way.

**Practices that target such gaps.** The CodeRabbit team recommends four:

1. Be explicit in specifications, and define what you want in the MPP (maximum possible product).
2. Ask Claude what is missing and which parts of the plan are implicit assumptions instead of explicit specifications.
3. Ask Claude to identify workflows or edge cases you may have overlooked.
4. Keep a record of work, a saved and reused chronicle of planning artifacts, to confirm before rollout that output matches intent.